`sandbox.filesystem.allowManagedReadPathsOnly`, set to `true`, stops a developer's own `sandbox.filesystem.allowRead` from opening paths to sandboxed commands in Claude Code when those paths are denied by `sandbox.filesystem.denyRead` or `Read` deny rules. The key belongs in the computer's managed settings, because the Enterprise Admin Console can't set it. Don't use it together with the console's **Block reads outside working directories** setting, which then no longer reaches sandboxed commands.